# Troubleshooting: surprising numbers and waits around Message Batches

These entries cover the Claude Message Batches API (beta endpoint `POST /v1/messages/batches`) and related beta Messages API parameters.

**Symptom: the batch was created hours ago and has not finished.**
A long wait does not by itself indicate a fault. A Message Batch starts processing as soon as it is created, but completion can take up to 24 hours.

**Symptom: `usage.output_tokens` is larger than the `max_tokens` in the request's `params`.**
Check whether the request uses server tools. The `max_tokens` limit applies to each call to the requested model. A request with server tools can call the model more than once, so the reported output can exceed the limit you set.

**Symptom: a request missed the prompt cache that an earlier request should have left.**
Turn on request-level diagnostics with the optional `diagnostics` parameter in `params`, and supply `previous_message_id` to identify the earlier request. The response then includes `diagnostics.cache_miss_reason`, which explains any prompt-cache divergence from that prior request.

**Symptom: the token count is the same with and without `compaction`.**
The `compaction` parameter asks `POST /v1/messages` to summarize the conversation in `messages`. The token counting endpoint, `POST /v1/messages/count_tokens`, accepts the parameter and ignores it. The number it returns is for the conversation in `messages` exactly as sent, so adding `compaction` to a counting call will not tell you the size of a summary.